The onboarding handbook at a small marketing agency tells new hires to visit anthropic.com/learn. The office manager who maintains it clicks the link during a review and arrives at a site she doesn't recognize. She wonders whether the link is broken or whether she mistyped it.

Nothing is wrong with the link. The address anthropic.com/learn now redirects to Claude Academy, which is generally available at academy.claude.com. Claude Academy gathers courses, tutorials and completion badges for Claude and AI in one place on the web. Previously, courses ran on a separate course site, and other material was spread across claude.com and Anthropic's docs.

New hires who follow anthropic.com/learn will therefore land on Claude Academy. If the manager wants the handbook to show the destination directly, she can replace the old address with academy.claude.com.